**Briefing: the MSCI Connector for Claude**

The MSCI Connector is a listing in the Claude marketplace, found at claude.com/marketplace/plugins/msci. It carries the tagline "Data you can build on", and the page offers an "Add to Claude" link for adding the connector to Claude.

MSCI describes what the connector offers in one sentence: "Entitlement-based access to our proprietary data and analytics spanning index, portfolio risk, sustainability, climate and private assets research." Two qualifiers in that sentence matter. The data and analytics are proprietary to MSCI, and access to them is based on entitlement. The five research areas that MSCI names are index, portfolio risk, sustainability, climate and private assets.

The listing names 24 tools. One of them, `calculate_metrics`, stands apart because its name carries no group label. The other 23 fall into groups by a label inside the name:

- `index`: nine tools
- `pa`: one tool
- `pci`: three tools
- `tpm`: three tools
- `rai`: four tools
- `at`: three tools

The `index` group is the largest, and three of its nine tools refer to methodology in their names. These are `list_index_methodologies`, `search_index_methodology` and `search_index_methodology_stack`. The first uses the plural "methodologies" and begins with `list`, while the other two use the singular "methodology" and begin with `search`.